Chloe's company has finished enrolling its laptops in device management, so she emptied the Claude Code policy in the claude.ai console to let the device policy take over. Minutes later, a developer reports that the old default model is still in use.

The switch isn't immediate. When an administrator clears server-managed settings to fall back to endpoint-managed settings, the ones deployed directly to devices, each machine keeps its cached settings until its next successful fetch. Claude Code fetches server-managed settings at startup and refreshes them hourly during a session.

A successful fetch doesn't change everything either. Keys that apply only at startup, such as `model`, stay in effect until the developer restarts Claude Code. Chloe should ask the developer to restart and then run `/status`, which shows which managed source is active on that machine.